**Routing Claude Models on Google Cloud (Anthropic managed) through a gateway**

Sending Claude Code's requests for Claude Models on Google Cloud (Anthropic managed) to an LLM gateway means replacing the offering's endpoint URL. The environment variable that does this is `ANTHROPIC_GOOGLE_CLOUD_BASE_URL`. Google Cloud's Agent Platform has its own endpoint override, `ANTHROPIC_VERTEX_BASE_URL`, so the two names should not be mixed up. Under the `env` key of `settings.json`, with a placeholder address, the override reads:

```json
{
  "env": {
    "ANTHROPIC_GOOGLE_CLOUD_BASE_URL": "https://llm-gateway.example.com"
  }
}
```